**Q: Every siege run polishes its draft a few times before finishing, right?**

Not every run. The refine step of the math-proof plugin's siege skill depends on the shape of the proof tail, the closing phase after the rounds. In the FULL tail, refine runs REFINE_STEPS times, with the steps named refine_2, refine_3 and so on, in order. Each pass is a single `math-proof-judge` sub-agent given the REFINE BRIEF. The SHORT tail, used when the ledger shows the headline goal settled and certified by two separate verify queries, has no refine step at all: it goes from the draft to a verify-only commit wave and then to finalize.